"Watch this week" and "Start here" are two parts of the handoff message that Claude writes under the `handoff` skill in Anthropic's On-Call Kit. "Watch this week" lists the 1–3 things most likely to page the incoming on-call, each with the reason and a link to its pattern, which is either a `lessons.md` tag or a reference file. "Start here" names the single highest-priority open item, together with its current state and next action.